**Q: What does a valid route look like when I deploy an MCP tunnel for Claude Enterprise with Docker Compose? Can I put `/mcp` on the end of the URL?**

No, the internal URL takes no path. A route maps a name to one of your internal servers, and the tunnel stack needs at least one. The name uses lowercase letters, digits, and hyphens. The internal URL has the form `scheme://host:port`. In the proxy config, `config/mcp-proxy.yaml`, two valid routes look like this:

```yaml
routes:
  docs: http://docs-mcp.example.corp:8080
  search: http://10.0.12.7:9000
```

An `https://` URL is allowed too, with one extra requirement: the proxy settings must include either `include_system_cas` or a mounted `ca_file`.